The Bio Research plugin for Claude has features for translational work. According to its marketplace listing, it can generate FDA/NIH-compliant clinical trial protocols, and it can apply a systematic framework for research problem selection. The listing places these two capabilities in the same translational group as the plugin's conversion of lab instrument output files.